A commercial laundry service runs its pickup-routing tool on a cloud machine with a public address. Other programs reach it without trouble, yet Claude's calls never arrive, and the developer finds this text in a log:

```text
IP validation failed
```

The message comes from the proxy of a Claude Enterprise MCP tunnel, the part that connects to MCP servers. It connects only to addresses inside an allowed range and logs that text for any other address. By default, the RFC 1918 private ranges are the only ones allowed, and the routing tool's address falls outside them.

The developer can allow another address range that covers this server, or give the server an address in the default private ranges. An IPv6 address wouldn't help, because the proxy reaches MCP servers over IPv4 only.